A platform engineer at a sports ticketing company maintains the rules for who can use which cloud services and how activity gets logged. A product team wants to add an AI model, and he would like it to follow the same rules and fit the tooling the developers already know.

Claude on Amazon Bedrock, the Claude API option fully managed by AWS, covers both needs according to Anthropic. Under what Anthropic calls unified governance, customers apply their own policies, logging, and access controls to Claude. For the developers, Claude is called through the Bedrock SDK, the software development kit for Amazon Bedrock, and can be integrated into the team's AWS workflows. He keeps his existing controls in charge, and the product team writes its calls with that SDK.